An unrecognized hook event name used to make Claude Code ignore the whole of `settings.json`, and version 2.1.101 ended that behavior. Resuming a session by its title also became possible in that release. If the title was assigned with `/rename` or with the `--name` flag, it can be supplied as the name in `claude -p --resume <name>`.